Wei, a new operations analyst at a Claude Enterprise bank, is asked to look up which members a company add-on is for. He has a ticket containing the add-on's display name and several long identifiers, and he is unsure which one belongs in the URL.

The Plugins API endpoint List Plugin Installation Settings takes one path parameter, `plugin_id`, a string holding the Plugin's ID. Plugin IDs begin with the prefix `plugin_`, which lets Wei pick the right value from the ticket. With the ID `plugin_01JyHfbRkZvD1gW7oTqXc3Ne`, the request is:

```
GET /v1/organizations/plugins/plugin_01JyHfbRkZvD1gW7oTqXc3Ne/installation_settings
```

An identifier starting with `org_` names an organization and does not go in this position. The Plugin must also be organization-owned, since the path returns 404 for a member-owned Plugin.